**Finding Microsoft 365 under Built-in servers**

To give users a Microsoft 365 server that runs on their own devices, an admin picks **Microsoft 365** from the **Built-in servers** list. Two routes lead to that list. One starts at **Add server** on the **Connectors** page of the Claude Desktop in-app configuration window. The other starts at **Add** under **Managed MCP servers**, found at **Organization settings > Desktop 3P > Connectors** in the Enterprise Admin Console. The entry this creates is the local Microsoft 365 connector of Claude Desktop on 3P.